**How do I look up one specific API key in my Anthropic organization from a script?**

Use the Retrieve API Key endpoint of Anthropic's Admin API. It is a GET request to `/v1/organizations/api_keys/{api_key_id}`, where you replace `{api_key_id}` with the ID of the key you want. The response holds information about that single API key in your organization.

```
GET /v1/organizations/api_keys/{api_key_id}
```

The lookup goes by ID, so have the key's ID at hand before calling. An example ID is `apikey_01BcDeFgHjKmNpQrStUvWxYz`. Keep in mind that the request needs an Admin API key, and that the response never includes the secret value of the key you looked up.